Someone who wants to write Pinterest Pins in Claude and then publish them or schedule them for later can find a plugin for that in the Claude marketplace. It produces image Pins, carousel Pins and video Pins, with titles, descriptions and alt text written for search engine optimization (SEO). According to its listing, every Pin is approved by the user. The plugin's name is MakeBox for Pinterest.